To avoid a 400 error when approving subagent tool calls in a Claude Managed Agents multiagent session (beta), let each call's own event trigger your `user.tool_confirmation`. The idle event's list of IDs can reach the session-level (primary) stream before the calls' events do, so replying from that list risks the error. Wait for the call's event there, then answer it if its `evaluated_permission` value is `ask`.